**Giving Cowork and Code sessions a built-in browser**

A third-party (3P) deployment of Claude Desktop can provide a browser inside Cowork and Code sessions and decide which sites Claude may open there. The site controls are `builtinBrowserAllowedDomains`, `builtinBrowserBlockedDomains` and `builtinBrowserDefaultDomainPolicy`. They shipped on 2026-09-17 in v2.2553.0, together with the key that offers the browser in the first place, `builtinBrowserEnabled`.